The technical lead of a furniture retailer wants one assistant for shoppers and another for the staff who change prices, and he wonders whether that is one program or two. The `anthropics/commerce-agents` packages treat these as two roles. The shopping agent serves a customer over a `StorefrontBackend`. The merchant agent serves an operator over a `MerchantBackend`, and each of its writes is a staged change that the host applies, so a price edit is staged by the agent and applied by the host.

When he tells `/scaffold-commerce-agent`, the scaffolding command in the commerce-builder Claude Code plugin, that he wants both roles, the result is two sibling modules. Each has its own backend, config, skills directory, and sessions. He doesn't need two processes: one may mount both, as `examples/retail/api/main.py` in the repository does.